The HIPAA entry for Claude Managed Agents, which is in beta, reads "Not eligible." Its scope is every sub-feature of Managed Agents. One of those sub-features is the agent toolset, the built-in tools that Claude calls autonomously during a session: `bash`, `read`, `write`, `edit`, `glob`, `grep`, `web_fetch` and `web_search`. The toolset therefore has no HIPAA eligibility of its own and shares the status of the whole product.